**Symptoms of missing agent infrastructure**

Anthropic's article "Don't let infrastructure slow down your agent build" (December 14, 2026) describes what goes wrong when a piece of the stack is absent. Each symptom below points to a missing component.

**Going live means reconfiguring every connection.** The missing piece is an MCP gateway, a single endpoint in front of the MCP servers through which an agent reaches systems. In its absence each system is its own integration with its own approval, credential, security review and audit log. No single place controls which data the agent can reach, so the switch from historical eval data to live production data happens one connection at a time.

**Evals crawl and nobody can repeat them.** This indicates there is no shared agent runtime. A laptop suffices for a demo, but 100 test cases at five trials apiece is 500 runs. Run in sequence, a few hundred are too slow, state is hard to keep between errors, and colleagues can't reproduce the outcome. The score is also weaker evidence, because the environment under test isn't the one being deployed.

**Failures have no explanation.** An observability platform is lacking. It processes transcripts (tool calls, their results and the agent's next decisions) under a schema and keeps them in durable, searchable storage alongside the test case or real-data ID and the versions involved. It also gives experts a place to review, since they won't read raw JSON and engineers can't judge domain correctness.

Anthropic offers a case where such a platform helped. On one forward deployed engineer engagement, the agent's summaries said only that some data wasn't available, and cases came out wrong. The traces showed the data-fetching tool failing on every call over an input key that needed trimming, and the fix took one line of code.